**`managedMcpServers` and `mcp_servers`: separate keys**

`managedMcpServers` is the key that Claude Desktop reads for itself, separate from `mcp_servers`, where MCP servers are listed for the Claude for M365 Office add-ins. Deleting the Microsoft 365 connector from `mcp_servers`, as is needed for add-ins on a third-party platform, therefore leaves Claude Desktop unaffected. When the Enterprise Admin Console sets up Microsoft 365 entries for Claude Desktop, the add-ins skip them, and users won't find them in the add-ins' "Connectors" menu.